**Unpausing: what waits and what starts unprompted**

Unpausing an agent on a self-hosted Claude Managed Agents server leaves its own sessions waiting for a message or for the answer to an open call. Custom tool calls and calls awaiting approval can still be open at `paused`. Three things can start work anyway: a coordinator's session can run the agent's work at once, scheduled deployments start sessions again, and a workflow run that ends can start a turn. Beforehand, pause or archive unwanted scheduled deployments, end each session's runs, and wait until they leave the list of open runs.